**Testing gateway policies in CI without a database**

An operator who wants to catch problems in `gateway.yaml` before rolling out a Claude apps gateway can validate the file and its managed policies in a pipeline that has no database. The pipeline has to define every environment variable referenced as `${VAR}` and supply every file referenced as `${file:/path}`. With Claude Code v2.1.334 or later, the option that does this is `--check config`:

```bash
claude gateway --config gateway.yaml --check config
```